A label reading `campaign: winter` has outlived its purpose on the secrets container of a charity's donor-thank-you tool, built on Claude Managed Agents. The developer was once burned by erasing a line that had no effect, so he considers overwriting the label with a dummy value.

No dummy is needed. The label is a `metadata` key, and with `ant apply`, the Anthropic CLI's file-sync command (`ant` 2.18.0 or later), deleting a `metadata` key from a resource's file does remove it.

```yaml
# vaults/team.yaml
display_name: Donor team
metadata:
  owner: fundraising
  campaign: winter   # delete this line
```

He removes the line and runs `ant apply vaults/team.yaml`.

His caution suits other nested keys, such as a toolset's `default_config` or its `permission_policy`. Deleting those can leave the old value in place, and a later update can reset them unannounced, so their full wanted value is written out instead.